**Q: A colleague insists Claude Managed Agents allows exactly one GitHub repository per session. True? We have a task that touches two codebases.**

That's mistaken. One session can mount multiple GitHub repositories, which suits a job spanning a frontend and a backend. In the Anthropic Java SDK's beta API, each repository is described by its own `BetaManagedAgentsGitHubRepositoryResourceParams`, with its own `url`, `mountPath` and `authorizationToken`:

```java
var resources = List.of(
    SessionCreateParams.Resource.ofGitHubRepository(BetaManagedAgentsGitHubRepositoryResourceParams.builder()
        .url("https://github.com/org/frontend")
        .mountPath("/workspace/frontend")
        .authorizationToken("ghp_your_github_token")
        .build()),
    SessionCreateParams.Resource.ofGitHubRepository(BetaManagedAgentsGitHubRepositoryResourceParams.builder()
        .url("https://github.com/org/backend")
        .mountPath("/workspace/backend")
        .authorizationToken("ghp_your_github_token")
        .build()));
```

Both entries here carry the same placeholder token, yet it is written once per repository because the token is a setting of each resource.